**Why `cited_text` came back as the whole article**

A user asks about one rule in a long article, and the citation returns every paragraph. That happens in the Claude API when the article was sent as a single text block, because each citation of a one-block result returns the full text. Finer boundaries come from dividing the article along its logical parts, for instance one part each for authentication, rate limits and error handling. Each part becomes its own text block in the `content` array of the `search_result` block, the block that carries citable text with its source and title.